An API team at a logistics firm wants every service to return errors in one house format, so their LLM gateway, the proxy in front of the model provider, repackages each upstream error while keeping its status code. Afterwards, Claude Code users start seeing `400` errors that used to resolve without anyone noticing.

The repackaging is the cause. Claude Code retries many rejected requests automatically, and most of that logic matches on the upstream's error wording. A gateway that wraps upstream errors in its own envelope breaks the recovery path even when the status code is preserved. The direct fix is to forward error response bodies unmodified. If the team keeps the envelope, its message has to carry a stable `capability_rejected:` token, such as `capability_rejected: thinking_signature` for a rejected thinking signature, so that Claude Code can tell what was refused.